**Q: My `loop.md` takes care of the release branch, but I'd also like Claude Code to watch a deployment in the same session. Where does a second recurring prompt go?**

It goes outside the file, because `loop.md` defines just one default prompt for bare `/loop`. You have two ways to schedule more prompts alongside it. The first is `/loop <prompt>`, with an optional interval:

```text
/loop 5m check the deploy
```

Because that command supplies its own prompt, Claude Code ignores `loop.md` for it and runs your text. The second way is to ask Claude directly, in natural language, to schedule the prompt. Either route creates a session-scoped task, and a session can hold up to 50 scheduled tasks at once.